Issuer and audience have both been checked character by character, and a factory shift-handover summarizer on Azure Kubernetes Service (AKS) still gets `401` `Authentication failed` when it trades its Microsoft Entra token for Claude access.

Workload Identity Federation has two more common Azure-side causes. The first is a federation rule that matches on a claim the token does not carry, which never passes. A v1.0 token, for example, holds the client ID in `appid`, not `azp`.

The second is lifetime. A tenant token-lifetime policy or Continuous Access Evaluation (CAE) can extend the `client_credentials` token past 7,500 seconds, the limit that the Claude Console's **Connect workload** wizard sets. If `exp` minus `iat` in the decoded token exceeds that, the fix is to edit the issuer on the **Issuers** tab of the Workload identity page and raise `max_jwt_lifetime_seconds` to match. A higher value keeps a leaked Entra token exchangeable for longer.